To let Claude Cowork shell commands reach a hand-picked list of domains without opening common package registries and `github.com` as a group, list the domains you want and choose **None** as the allowlist value. On individual plans that means entering them under **Add a website** and setting **Which sites to allow** to **None**. A Team or Enterprise admin uses **Additional allowed domains** and sets **Domain allowlist** to **None**. The `anthropic.com` and `claude.com` hosts stay reachable too.